A head of M&A legal is tired of reformatting drafts so they match the memos her executives already know how to read. The diligence-issue-extraction skill in Anthropic's corporate-legal plugin writes each finding according to the finding template in the practice `CLAUDE.md`, matching the team's seed memo. If the seed memo used this layout, Claude is told to use exactly that:

```
Issue #N: [Title]
Category: [request list category]
Severity: [level per house scheme]
Documents: [VDR path + doc name]
Finding: [what the document says and why it matters]
Recommendation: [price adjustment / indemnity / consent required / rep & warranty / walk]
```

Here VDR means the virtual data room, and severity follows the house scheme. This layout is an example rather than a fixed form: if her seed memo was written in bullets, the skill says to write bullets.